Hoping to skip a conversation with the cloud team about access rules, a developer at an aquarium-maintenance service plans to paste a single secret string into the script that writes tank-care reminders with Claude.

That string would be an API key for Claude Platform on AWS, and it doesn't shorten the list of IAM permissions. A principal that uses an API key needs everything required of a principal that signs requests with AWS Signature Version 4 (SigV4), and one action more:

- `aws-external-anthropic:CreateInference` on the workspace
- `sts:GetWebIdentityToken`
- `sts:TagGetWebIdentityToken`
- `aws-external-anthropic:CallWithBearerToken`

The last action is specific to keys. The cloud team grants it to the principals that should be allowed to use API key authentication. The key suits simpler integration paths such as this script, but the developer still has to request all four actions.